A surge in user numbers created early scaling problems for a South Korean AI legal assistant, which needed higher API usage limits to keep up. Anthropic's customer service team supported the fix, and Anthropic's case study says the issues were settled quickly so that the service stayed reliable. The assistant was SuperLawyer, which Law&Company powers with Claude.